A manufacturer's chief executive asks why a profitable quarter produced so little money in the bank, and the FP&A analyst needs a bridge between the two figures. The indirect-method cash flow reference format in the financial-statements skill, part of Anthropic's knowledge-work-plugins finance plugin, lays out that bridge under operating activities. It starts from net income (loss) and applies seven reconciling adjustments: depreciation and amortization, stock-based compensation, amortization of debt issuance costs, deferred income taxes, loss (gain) on disposal of assets, impairment charges and other non-cash items. Seven changes in operating assets and liabilities come next: accounts receivable, inventory, prepaid expenses and other assets, accounts payable, accrued liabilities, deferred revenue and other liabilities. The result is labelled Net Cash Provided by (Used in) Operating Activities. The analyst fills in each line in that order.